# Questions and answers: reading deployment run history

Claude Managed Agents (beta, header `managed-agents-2026-04-01`) can start agent sessions from a cron schedule through a scheduled deployment. Each trigger attempt leaves a record called a deployment run.

**How do I see all runs for one deployment in Python?**
Iterate over the list call, where `client` is the SDK client:

```python
for run in client.beta.deployment_runs.list(
    deployment_id=deployment.id,
):
    print(run.created_at, run.session_id or run.error.type)
```

Each line shows the session ID for a success or the error type for a failure.

**Can I skip the successful ones?**
Yes. Adding `has_error=True` limits the results to runs with errors, and you can then print `run.error.type` and `run.error.message`.

**How do I recognize a failure?**
Its `session_id` is `null`, and it has an `error` object with a `message` and a `type`. The type explains why the session was not created, with values such as `session_rate_limited_error`, `agent_archived_error` and `environment_archived_error`.

**The run succeeded. Where do I follow the agent's work?**
Take the run's `session_id`, which identifies the active session that was created, and track that session's events with the event stream or webhooks.

**Can I be notified of outcomes?**
Webhooks report them. Deployment run events cover the result of each scheduled run, and Deployment events cover lifecycle changes to the deployment.

**How do I get one specific run?**
Call `GET /v1/deployment_runs/{deployment_run_id}`. In a webhook handler, the ID to use is the `data.id` of the `deployment_run` event.